**Q: Can Claude Code jump to definitions and see type errors the way my editor does? Would that eat a lot of context?**

It can, through code intelligence, which connects Claude to a language server. After each file edit, type errors and warnings load into context. When Claude looks up a symbol, it gets definition, reference, and type information on demand.

The context cost is low. Symbol lookups often replace broad file reads, so net context use can even go down.

One setup step is required: the LSP tool is inactive until you install a code intelligence plugin for your language. If Claude isn't getting these diagnostics, check for that plugin first.